At a language-school homework platform, several administrators from different schools may click "Link your Claude organization" within the same minute. The developer needs to match each returning browser to the right school and to prove that the platform's server began each approval.

Linked billing, in the Claude Platform OAuth beta, uses two values for this, and your back end creates both when the customer clicks. One is `state`. The other is a PKCE code verifier, a random secret that proves your back end started this approval. In Python:

```python
import secrets

state = secrets.token_urlsafe(32)
code_verifier = secrets.token_urlsafe(64)
```

Store both on your back end, tied to the browser session and to the school's record. After approval, a matching `state` in the callback shows that the same browser came back, and the verifier goes to `auth.claude.com` with the code exchange. Beta behavior can change.